The Claude app answers a destination comparison request by researching each place and producing a multi-sheet spreadsheet file. The file holds visual comparisons, detailed ratings across 10+ dimensions, cost breakdowns and direct links to tourism resources, formatted with design elements meant to make the decision clear. The research relies on web search, which is turned on with the Web Search toggle in the chat bar, or happens without a toggle in the new Claude experience.